Speed matters for a sports-trivia bot that replies in a group chat during matches. On Claude Fable 5.1, one system prompt line kept its answers quick: "answer directly without deliberating." After the upgrade to Claude Fable 5.2, the developer sees the model thinking before it replies and starts drafting a more forceful version.

The setting to change is effort, which determines how much the model thinks, how long a turn takes, and how many tokens it uses. Claude Fable 5.1 usually followed a line like that one. On Claude Fable 5.2, it doesn't stop the model from thinking at `medium` effort and above, and the default on the Claude API is `high`.

Remove the line and lower the effort level. Rerun your effort sweep against your own evals, since the amount of thinking at each level can differ between models.